**`ConfigError::Credentials` versus request-time failures (Anthropic Rust SDK)**

`ConfigError::Credentials` is what the Anthropic Rust SDK's `build` method returns when the profile named by `ANTHROPIC_PROFILE` cannot be used. Other problems in the credential search are not reported by `build`. They cause the requests that need a token to fail. One example is an environment with missing workload identity variables, such as no `ANTHROPIC_ORGANIZATION_ID`, and no active profile to fall back on. A successful `build` is therefore not proof that a working credential was found.